A volunteer keeps the mailing list for a community choir. New singers join, others change their details or leave, and the director keeps asking how many people are on the list. She wonders whether Claude can help with this upkeep.

The MailerLite plugin for Claude provides eight subscriber tools and one import tool:

```
add_subscriber
get_subscriber
update_subscriber
list_subscribers
get_subscriber_activity
get_subscriber_count
delete_subscriber
forget_subscriber
get_single_import
```

Going by the names, a new singer matches `add_subscriber`, changed details match `update_subscriber`, and the director's question matches `get_subscriber_count`. Looking people up falls to `get_subscriber`, `list_subscribers` and `get_subscriber_activity`. The plugin lists `delete_subscriber` and `forget_subscriber` as two separate tools, and `get_single_import` is the one for imports. The marketplace listing says that subscribers are managed with natural language prompts once Claude is connected with MailerLite.